Numbers from an unsound LLM evaluation can look confident while favouring the wrong model or configuration, and sweeping such an eval across many settings only multiplies the error. That reasoning explains why a health audit of the eval comes before any sweep in Anthropic's "Picking the Right Model" workshop materials from Code with Claude. The audit is Phase 1 of the eval-audit-and-sweep skill, documented in `references/audit.md` under the `rightmodel` folder of the `anthropics/cwc-workshops` repository on GitHub, which is labelled as not maintained and not accepting contributions.